An audio-guide company supplies museums with an app in which Claude helps visitors, and the developer needs a quick way to judge how much freedom each feature gives those visitors. Claude Platform sorts offerings into promptable and non-promptable, which matters when you offer your own customers (end customers) Enterprise Frontier Safeguards (EFS) or, on certain models, zero data retention (ZDR).

The test is two questions about what an end customer can do in the offering:

1. Can they tell Claude what to do in their own words?
2. Can they get back whatever they ask for?

Yes to both means promptable. No to one or both means non-promptable, with one condition: a "no" counts only if the product enforces it. If the developer merely expects visitors to stick to exhibit questions and nothing in the app holds them to that, the "no" doesn't count.